**Q: I'm writing a parser for our Claude Enterprise audit log export. What columns and types should I expect?**

There are nine columns:

- `created_at` (datetime): when the log was written
- `actor_info` (`dict[str, Any]`): information on the actor, if available
- `event` (`AuditEventType`): the type of event
- `event_info` (`dict[str, Any]`): other information relevant to that event type
- `entity_info` (`dict[str, Any]`): the entity affected by the operation, if relevant
- `ip_address`, `device_id`, `user_agent` and `client_platform` (each `str | None`): filled if available

Have your parser accept missing values in those last four columns. The contents of `event_info` depend on the event; `user_name_changed`, for example, carries `old_name` and `new_name`.